A developer building a recipe-planning app wants a terminal window that prints what the nutrition helper says during testing and exits once the helper stops to wait.

Claude Managed Agents (beta) gives each agent in a multiagent session a session thread with its own event stream. The Python SDK opens it as a context manager:

```python
with client.beta.sessions.threads.events.stream(
    thread.id,
    session_id=session.id,
) as stream:
    for event in stream:
        match event.type:
            case "agent.message":
                for block in event.content:
                    if block.type == "text":
                        print(block.text, end="")
            case "session.thread_status_idle":
                break
```

An `agent.message` event holds its output in `content` as blocks, so the loop prints only those of type `text`. The `session.thread_status_idle` event means the agent is awaiting input, which makes it the point to leave the loop. Anything the helper said before the stream opened isn't replayed.